The Description-Discernment loop is the subject of a lesson in the Claude Academy course "AI Fluency: Framework Foundations." In this lesson, learners take a real project they planned earlier in the course and carry it out with Claude, applying Description (stating what they need) and Discernment (evaluating what comes back). The lesson trains learners to run productive feedback loops between these two skills and to create results through human-AI collaboration that exceed what either the person or the AI could achieve alone.